# Code review: a CI step that runs Claude Code in a checked-out repository

**Submitted line**

```bash
claude -p "What does the auth module do?"
```

**Comment 1: repository configuration runs unprompted.** This job works in folders that nobody has trusted. When `--bare` is absent, `claude -p` runs any hooks in the project's `.claude/settings.json` and connects any MCP servers in its `.mcp.json`. Neither the workspace trust dialog nor a per-server approval prompt is shown. The step needs no hooks, so bare mode fits.

**Comment 2: what bare mode keeps.** Claude Code continues to read settings files and their permission rules under `--bare`. A hook in `~/.claude/settings.json` won't run, however, and neither will an MCP server from the project's `.mcp.json`.

**Comment 3: supply the team's server explicitly.** In bare mode the only MCP servers that connect are those given on the command line, for example through `--mcp-config`. Anyone trying the flag interactively should also know that the automatic IDE connection is skipped unless `--ide` is passed. These server limits hold fully from Claude Code v2.1.286.

**Comment 4: other context.** Claude has the Bash, file read, and file edit tools in bare mode. Further context comes from flags: `--append-system-prompt` or `--append-system-prompt-file` for system prompt additions, `--settings <file-or-json>`, `--agents <file-or-json>` for custom agents, and `--plugin-dir <path>` or `--plugin-url <url>` for a plugin.

**Suggested line** (with `ANTHROPIC_API_KEY` set, and `ci-mcp.json` being the team's own file)

```bash
claude --bare -p "What does the auth module do?" --mcp-config ci-mcp.json --allowedTools "Read"
```